Ask a general-purpose chat assistant built on Claude to design a workout, and the replies can take many forms. The Claude Cookbook's "Building evals" recipe, published March 3, 2024, notes that such open-ended questions yield varied answers that cannot be graded with code, meaning methods like string matching and regular expressions. One option for scoring them is to have a person judge each output, the method that the recipe calls human grading.